**Decision guide: how much review does this AI output need?**

AI tools such as Claude are capable, but they have limitations. No single level of checking suits every task, so set your scrutiny by answering three questions.

| Question | What it covers |
|---|---|
| What am I asking? | The kind of task you gave the AI |
| What are the stakes? | How much depends on the output being right |
| How verifiable is the output? | How readily you can check it against something else |

**If you need to confirm claims,** ask the AI for its sources and then check those sources yourself.

**If you want to test whether an answer holds up,** pose the same question in several ways and look for consistency among the responses.

**If the task is based on documents,** ask the AI to quote directly from the material instead of paraphrasing it.

**If you choose a lighter review,** say so. You do not have to stand behind everything you make with AI, because that decision belongs to you. An AI diligence statement, which is a transparent acknowledgment of the part AI played in your work, can tell readers how to approach what you are handing them. One short form reads:

> I asked Claude to summarize this article. Here's the summary; read it with discernment.

A note like this signals how others should treat the summary. It also leaves you free to decide, task by task, how much review to provide, so a quick article summary and a report you fully vouch for can carry different statements.